The "Ask Claude" intent in Claude for iOS, which sends questions and tasks to Claude without opening the app, uses the default model that the user sees when opening the Claude app. This holds when the intent is used on its own, for example through Siri, Spotlight search or the Share menu, and when it runs as an action inside a shortcut. The intent is available on iOS 18 and above.